# How sessions behind the self-hosted Agent Proxy get access to hosts

Claude Code sessions on self-hosted runners reach outside hosts through the self-hosted Agent Proxy, which is in public beta. The list of allowed hosts is kept in a Claude Tag bundle that applies to the runners' sessions. Every host that sessions need belongs there, with two exceptions: the Anthropic API's host and the Anthropic hosts that are allowed by default.

A host enters the bundle in one of two ways. One that requires a sign-in gets a credential, and one that doesn't gets a **Domain** entry. When a credential's value should remain on the proxy's side, the bundle uses a secret reference for it.

Git hosts need an extra step. A runner that doesn't use Anthropic-managed git needs each host that it clones from over HTTPS to be allowed in the bundle. A domain entry starts as **Read-only** and stays so until someone changes its methods, yet `git clone` sends `POST` requests. A freshly added entry for a git host is therefore not enough until `POST` is allowed. The other methods should stay off unless sessions need them.

A bundle can also apply more widely than the self-hosted runners it was written for. Its **Everywhere** switch, when on, extends it to sessions started at claude.ai/code. The switch extends it to cloud sessions in Anthropic-hosted environments as well, and a request hook configured on your Agent Proxy doesn't run in those environments. A credential in such a bundle is then usable by sessions whose requests the hook never sees. The switch deserves a look in two situations: when a credential is added to a bundle, and when self-hosted runners come to rely on a bundle that already exists.